**Could a group cleanup script in my org affect another team's org?**

*Chatty version: we're one of four linked Claude Enterprise orgs, and I want to delete unused groups. My key was made in our org, so I figure I can't break anyone else's setup. Right?*

Wrong, unfortunately. Groups don't belong to your organization. They belong to the parent organization, and its linked organizations share them. The group scopes on an Enterprise Admin API key act on those shared groups, so they can reach beyond the organization where the key was created.

With `write:rbac_groups`, a key creates, renames, and deletes groups and adds or removes group members. A group that looks unused from your side is still shared with the other linked organizations. `read:rbac_groups` reads groups and their members, which lets you review them before you delete anything.